`updateMask` is the field of a `setPublisherModelConfig` request that keeps a model's other settings intact on Claude Models on Google Cloud (Google managed). Its value depends on what you are changing. When you turn on data sharing (Anthropic's access to your prompts and responses) for Claude Opus 5.6, set it to `dataSharingEnabledProvider`; leave the field out and the request replaces other settings such as logging. When you change logging, set it to `loggingConfig`, which keeps the separate data sharing setting on.